**`allowed_domains` in the web search tool schema**

`allowed_domains` is a field that can be added to the schema of Claude's built-in web search tool. It limits searches to the specific domains it lists. This Python example for the Claude API confines Claude to nih.gov:

```python
web_search_schema = {
    "type": "web_search_20250305",
    "name": "web_search",
    "max_uses": 5,
    "allowed_domains": ["nih.gov"]
}
```

The field takes a list of domain names and sits beside `type`, `name` and `max_uses`.